Before letting an assistant near his sales records, Devon, who owns a small print shop, wants two answers: what exactly will be inspected, and will anything change without his knowing?

The deal cleanup checklist in `crm-autopilot`, a skill in Anthropic's small-business plugin, answers both. It covers seven items on a deal in a CRM such as HubSpot or Salesforce:

1. Last activity date
2. Next step
3. Deal stage
4. Close date
5. Amount
6. Associated contacts
7. Notes hygiene

The skill tells Claude to work through every one of these items, so a cleanup doesn't stop after the first problem. Findings come back as a review list, and Claude writes only what the user approves. If Devon accepts a new close date and rejects a suggested contact, only the date is written.